A platform architect, Noor, is comparing identity vendors before her team protects an HTTP-based Model Context Protocol (MCP) server. The vendors' feature sheets list RFC numbers, and she needs a list to compare them against.

MCP authorization builds on eight existing specifications:

- OAuth 2.1: the core authorization framework
- RFC 9728: Protected Resource Metadata
- RFC 8414: Authorization Server Metadata
- OpenID Connect Discovery 1.0: the alternative to RFC 8414
- RFC 8707: Resource Indicators
- RFC 9207: Authorization Server Issuer Identification
- OAuth Client ID Metadata Document: client IDs that are URLs
- RFC 6750: Bearer Token Usage

Two of these are IETF drafts, `draft-ietf-oauth-v2-1-13` and `draft-ietf-oauth-client-id-metadata-document-00`. MCP works with any authorization or identity system that meets its requirements, so Noor should check each vendor against the MCP Authorization specification. Authorization is optional, and stdio servers should retrieve credentials from the environment instead.